**All I have spare is a tiny single-core VM. Am I locked out of trying self-hosted Claude Managed Agents with Docker Compose?**

You can still try it with one extra setting. The Compose stack for self-hosted Claude Managed Agents expects a host with at least two CPUs, and either x86-64 or Arm is accepted. On a smaller host, set `CMA_SANDBOX_CPUS` to the host's CPU count at the time you create `.env`, the file beside `docker-compose.yml` from which Compose reads the stack's secrets. For a VM with one CPU, the line is:

```text
CMA_SANDBOX_CPUS=1
```

A host with two or more CPUs meets the prerequisite and doesn't need this adjustment.